**Whose rule was deleted outside the API?**

A `ccr_agent_proxy_rule_deleted` event names its Claude Tag Bundle credential in `cascade_trigger_credential_id` when the deletion came through the Claude Tag API. For other rule events with no direct credential ID, work backward to the rule's creation, provided the Activity Feed recorded it. `injected_credential_id` on that `ccr_agent_proxy_rule_created` event gives the credential; domain entries leave it unset. Should the value appear as `previous_credential_id` on a subsequent `ccr_agent_proxy_credential_rotated` event, use that event's `credential_id` as the new `id`. The field shared by the two rule events is `rule_id`.